# Tutorial: a first request to an OAuth-protected MCP server

Suppose you have the URL of a remote Model Context Protocol (MCP) server that requires OAuth, and you want `claude-opus-5-6` to use its tools. The MCP connector does this from the Messages API without an MCP client. It is in beta on every model and supports all of them. The Messages API route is offered on the Claude API, Claude Platform on AWS, Claude Models on Google Cloud (Anthropic managed), and Microsoft Foundry.

**1. Get a token.** Obtaining the OAuth access token is your application's task, and so is refreshing it. The value goes in `authorization_token`.

**2. Describe the server and its toolset.** Every request needs `mcp_servers` and a matching `mcp_toolset` entry in `tools`:

```json
{
  "model": "claude-opus-5-6",
  "max_tokens": 1000,
  "messages": [
    {"role": "user", "content": "What tools do you have available?"}
  ],
  "mcp_servers": [
    {
      "type": "url",
      "url": "https://mcp.example.com/sse",
      "name": "example-mcp",
      "authorization_token": "YOUR_TOKEN"
    }
  ],
  "tools": [
    {"type": "mcp_toolset", "mcp_server_name": "example-mcp"}
  ]
}
```

**3. Compare the names.** The string `example-mcp` occurs twice. `mcp_server_name` links the toolset to its server by repeating that server's `name`.

**4. Add a beta header.** `mcp-client-2026-11-21` works on all four platforms.

**5. Know the data terms.** Because the request goes to `/v1/messages` with `mcp_servers`, it is eligible for neither zero data retention nor HIPAA coverage. Anthropic's standard retention policy governs the data.

Managed Agents arranges steps 1 and 2 another way. The MCP servers are declared on the agent, and each session references a vault for credentials, so the agent definition holds no secrets.